Amara has an idea for the Model Context Protocol (MCP) in an area that an existing Working Group covers. She would rather skip the group and ask the Core Maintainers directly, and she also wants to know how she would ever find out if her idea was pushed back.

MCP SEP-3398 (Release Cycle Updates, accepted 2026-10-14) explains why the Working Group step helps. Core Maintainers have limited review capacity, and Working Group review adds domain feedback and prototypes to a proposal (a SEP) before it takes up Core Maintainer agenda time.

For visibility, SEP-3398 calls for a public SEP review queue at voting.modelcontextprotocol.io/p/seps, which makes priorities and deferrals visible. Setting up that queue is part of the work required before SEP-3398 becomes Final. Amara should develop the idea with the Working Group and then follow its standing in the queue.